**The `Referenced file` label in Claude Code**

The `Referenced file` label, shown with a file's name after compaction in Claude Code, means Claude has only that file's path and not its contents. On Claude Code v2.1.345 or later, compaction gives Claude the paths of up to five of the most recently modified files among those it read or edited, so that it can read them again.